The SigV4-signed Host header in Claude Code requests was changed in version 2.1.285. When a request goes to a base URL with a non-default port, that port is included in the header. The change applies to Bedrock, Mantle and Claude Platform on AWS requests.